**A custom Azure role for the server's identity**

On Azure, the identity behind a self-hosted Claude Managed Agents server needs a custom role, assigned on the key vault that holds its credential secrets. That key vault should be the deployment's own and use Azure role-based access control. After the assignment, verify it with `cma-server validate-store`, which creates, reads and deletes a test secret, and don't depend on the key vault until the check has run. The role definition comes from a template in the archive: `iam/azure-key-vault-role.json`, in which you first replace `SUBSCRIPTION_ID`.